Claude 3.5 Haiku served as the AI Copywriter model at Apollo, the sales engagement platform, as described in Anthropic's customer story. In that role it generated all AI-driven outbound messages, from personalized emails to follow-up sequences. When a user clicked to create a message, the model wrote copy tailored to the prospect's industry, role and interests.